The 1-hour cache duration in Claude API prompt caching keeps cached content available longer than the default duration, and it suits loops that wait on humans between turns. Its cache writes cost 2x the base input price, compared with 1.25x for the default. The higher write price is recovered only through cache misses that the longer lifetime prevents. When gaps between requests exceed an hour, the 1-hour duration costs more than the default.